**Q: Can I save `next_page` from the Compliance API remote session messages call in my database and resume from it next month?**

Don't. On the Claude Compliance API endpoint `GET /v1/compliance/apps/sessions/remote/{claude_remote_session_id}/messages`, `next_page` is an opaque token. Its format may change without notice, so it should be neither parsed nor stored long-term.

Its job is to get you the following page: take the `next_page` value from one response and pass it unchanged as `page` in the next request. When no rows exist after the current page, `next_page` is null, and that is your signal to stop. Keep paginating until you reach that null.